# Worked example: a quarterly board deck with two Claude skills

An operations lead prepares a board presentation once a quarter. The job is infrequent, yet each round begins the same way: gathering financial data, operational metrics and strategic updates, then explaining to Claude how the pieces fit together and what the slides must look like.

**Is occasional work worth a skill?** It is when setup means assembling several files, tools or requirements. A skill, which is a packaged approach Claude loads when a task matches, captures that setup once and keeps it ready for the next occasion. The lead creates a board presentation skill that pulls the three kinds of input into a quarterly review. Product launch and market analysis skills are justified on the same grounds.

**What about the look of the deck?** Its quality depends on particular assets, so the lead also creates a brand compliance skill containing logo files, color codes, approved fonts and layout templates. Skills for technical documentation (notation guides, diagram templates) or legal contracts (clause libraries, approval checklists) follow this materials-based pattern too.

**The next quarter.** The lead asks Claude for the board presentation. The task calls on two areas of expertise, and skills combine automatically in that situation, so they coordinate without the lead listing each one.

**Why the result improves.** Quality standards, reference libraries, validation frameworks and proven methods can all be packaged inside skills. Prompting alone would need extensive explanation and repeated rounds to get comparable output.

The lead needs Code execution and file creation enabled, on any of the Free, Pro, Max, Ultra, Team or Enterprise plans. On Team and Enterprise, an organization Owner controls that setting and Skills.